Running a deployment, unpausing a deployment and sending session events are Claude API calls that fail from a `limited` cloud sandbox in Claude Managed Agents (beta). The response is 400 when the key belongs to the session's organization. When another organization owns the key, the call can return either 400 or 403. The error reaches sandboxes in stages from December 14, 2026, so these calls should be moved out of the sandbox even if they still succeed.